**Someone told me the animation you see when signing up for Claude Design was made in Claude Design. True?**

True, with a twist: it was made in the tool, but not directly. Nate Parrott, the Anthropic product designer who built Claude Design, says he is not an animator. So he took two steps. First he had Claude Design build him a bespoke video editor. Then he used that editor to create the intro animation that plays at signup. He listed the project among recent examples of his own work in an article dated July 24, 2026.